**Two services, two thinking modes: can one warm-up routine serve both?**

*Service A sends `thinking: {"type": "adaptive"}`. Service B, on an older Claude model, sends `thinking.type: "enabled"`. I'd like a shared function that copies each service's settings into a `max_tokens: 0` request.*

It will work for A and fail for B. A `max_tokens: 0` pre-warm on the Claude API can carry adaptive-thinking settings, so copy A's `thinking` and `effort` values directly. Extended thinking (`thinking.type: "enabled"`, accepted only on Claude 4.6 and earlier models and on Claude Mythos Preview) is rejected alongside `max_tokens: 0` with `invalid_request_error`, so B's configuration cannot be reproduced. Branch on the thinking type. For B, any warm-up is unmatched, so check `cache_read_input_tokens` on the first real request to see whether it helped.